Missing Managed Agents beta access on the org and a data retention policy under which the agent's model is unavailable are two different problems that look alike when provisioning the Claude Managed Agents × CopilotKit finance assistant. In that quickstart, named copilot-kit-ag-ui, either one surfaces as a 403 or 404 from `ant apply`, so both the beta access and the retention policy are worth checking.